**Surely sandbox network rules don't touch web tools?**

*Web search and web fetch run outside the sandbox in Claude Managed Agents, so I can lock the environment down to limited networking without affecting them, right?*

The first half is correct and the conclusion is wrong. Those two tools do run outside the sandbox, but in a Claude Managed Agents (beta) environment with `limited` networking, the `allowed_hosts` list applies to them as well. When the list names no hosts, web fetch and web search return no pages or search results. An agent that relies on either tool needs the hosts it uses added to that list.

Watch the spelling in your SDK language: the list is `allowedHosts` in Java and PHP, and `AllowedHosts` in C# and Go.